# Loud and silent problems on Claude Fable 5.2 and Claude Mythos 5.2

Tests for a migration to `claude-fable-5-2` or `claude-mythos-5-2` need to cover two kinds of problem. Some mistakes return an error. Others let the request succeed while the model works without its earlier reasoning.

## Problems that return an error

| What the request does | Result | Fix |
|---|---|---|
| Sends `thinking: {type: "disabled"}` | 400 | Remove it, because adaptive thinking is always on |
| Sends `thinking: {type: "enabled", budget_tokens: N}` | 400 | Control depth with the effort parameter |
| Sets `temperature`, `top_p` or `top_k` | 400 for certain values | Omit all three, as on Claude Fable 5.1 |

With adaptive thinking, Claude Fable 5.2 and Claude Mythos 5.2 determine when and how much to think. Effort has five supported levels and defaults to `high`, the same default as Claude Fable 5.1.

## Problems that return no error

**A model switch in an existing conversation.** Some switches to or from either 5.2 model discard the conversation's reasoning, and going back to Claude Fable 5.1 is an example. The outcome depends on the specific switch, so confirm that it preserves reasoning before you make it.

**Thinking blocks from another account.** The API drops a 5.2 thinking block when the sender is neither the account that produced it nor a linked account. You can make this case visible by sending the `thinking-binding-controls-2026-08-01` beta header. The response then reports each dropped block in `input_transformations` with `reason: "organization_binding_mismatch"`. That reporting applies on the Claude API and Claude Models on Google Cloud (Google managed).